**`anthropic_beta_memory_store` and the archived exception**

`anthropic_beta_memory_store` represents an agent memory store in the Anthropic Terraform provider, and `terraform destroy` deletes it unless the store is archived. For `anthropic_beta_memory`, destroy deletes the document. Three more Claude Managed Agents types are deleted as well: `anthropic_beta_environment`, `anthropic_beta_vault` and `anthropic_beta_vault_credential`. All five call beta APIs. Deletion protection, which some provider resources have and which is on by default, makes destroy stop with an error while it's on.